**Q: Our app is pinned to `claude-haiku-4-5-20251001`. Can that one use remote MCP servers, and which other 4.x models can?**

It can. The MCP connector is the beta feature that connects the Claude Messages API to remote Model Context Protocol (MCP) servers, and it supports six Claude 4-series models:

* Opus: `claude-opus-4-8`, `claude-opus-4-7`, `claude-opus-4-6` and `claude-opus-4-5-20251101`
* Sonnet: `claude-sonnet-4-6`
* Haiku: `claude-haiku-4-5-20251001`

Two of these IDs carry a date suffix, the Opus 4.5 one and your Haiku 4.5 one, while the other four do not. You can keep your pinned model, then add `mcp_servers`, a matching `mcp_toolset` in `tools` and the beta header to each request.